**Project instructions that work with any system prompt**

Project conventions often need to reach Claude regardless of which system prompt an agent runs on. The Claude Agent SDK handles this by placing persistent project context into the conversation itself, so the system prompt stays exactly as configured. An agent on a custom prompt string receives that context just as one on the `claude_code` preset does, provided the relevant setting source is turned on. The files that hold these instructions are named CLAUDE.md.